Design-space-explore, a skill in Anthropic's Claude for Manufacturing plugin, never edits the base CAD model in place. Every variant is a new document or a clearly named configuration, and Claude states what was created, with its document reference, as each one completes rather than only at the end. The base model is what the engineer will keep working from after the run. Re-running the skill cannot recover an accidental edit to it, because the input the next run needs would already be gone.